Priya, a site reliability engineer, speaks most of her Claude Code prompts, and they normally send themselves. When she switches the CLI into shell mode and says a long line, the text appears but nothing happens until she touches the keyboard.

In shell mode, Claude Code voice dictation inserts the transcript and waits for `Enter` instead of submitting it. This holds in both cases that would otherwise send automatically: tap mode, where a second tap of `Space` sends a transcript of three or more words, and the `autoSubmit` setting in the `voice` settings object, which sends on key release in hold mode. Priya reads the transcribed line and presses `Enter` when she wants it sent.

The behavior requires Claude Code v2.1.333 or later. As with all dictation, she needs a Claude.ai sign-in and a local microphone.